**Q: Our gateway is already registered in Claude Tag. To put it in a second bundle, do I just type its address into the connect dialog again?**

There's a more direct way. On the **Federated agent access** page, find the gateway's row in the **Gateways** table and click **Add to bundle**. On a row that is already in a bundle, as yours is, the button reads **Add to another bundle**. Entering a registered address again normally reruns the connection check without changing the stored result, and then moves on to the bundle step. That extra run counts toward the organization's limit on checks unless **Skip the check** is selected, and exceeding the limit produces "Too many checks in a short time."